**`refreshTokens` helper in the Zoom plugin's In-Client OAuth example**

`refreshTokens` is a backend helper in the In-Client OAuth example of the partner-built Zoom plugin in Anthropic's `knowledge-work-plugins` repository. It POSTs the stored `refresh_token` to Zoom's token URL with the same Basic client ID and secret header used for the code exchange. The access token, refresh token and expiry in the session are then replaced with values from the response.

```javascript
async function refreshTokens(req) {
  const { refresh_token } = req.session.tokens;

  const response = await axios.post('https://zoom.us/oauth/token', null, {
    params: {
      grant_type: 'refresh_token',
      refresh_token
    },
    headers: {
      'Authorization': 'Basic ' + Buffer.from(
        `${process.env.ZOOM_APP_CLIENT_ID}:${process.env.ZOOM_APP_CLIENT_SECRET}`
      ).toString('base64')
    }
  });
  // ...
}
```